A `ProspectorCompany` record, Common Room's object type for a net-new company, offers seven fields: company name, domain, size, industry, capital raised, revenue and location. An `Organization` record, the type for an account already in Common Room, exposes what the Common Room plugin's Prospector usage guide calls "Everything", listing signals, scores, CRM data, RoomieAI and community activity. The plugin is a partner-built entry in the GitHub repository anthropics/knowledge-work-plugins.